Tokenization is the encoding of text into tokens, the smallest units of a language model such as Claude. Larger tokens improve data efficiency during inference and pretraining, and they are used when possible. Smaller tokens allow a model to handle uncommon or never-before-seen words. The method chosen can affect the model's performance, its vocabulary size, and its ability to deal with out-of-vocabulary words.